**Q: Our team lives in Slack. When one person asks an AI for help privately, nobody else knows what was requested. Is there an Anthropic product for shared work?**

Yes, Claude Tag is designed for work that belongs to the team. People tag Claude in Slack and delegate in the open, which keeps everyone in the loop. That addresses the problem you describe, since the request is made openly instead of privately.

A useful way to choose is to ask who owns the work. If it is the team's, Claude Tag fits. If you want to brief Claude on a task, step away, and return to results, that describes Claude Cowork. Claude Academy (academy.claude.com) has free learning material on Claude Tag.